**Automatic registration (DCR)**, also labeled **Register automatically**, is one of the **OAuth client** options for a custom connector in Claude, the setting for how Claude identifies itself to a remote MCP server's authorization server. DCR is Dynamic Client Registration. With it, Claude registers OAuth clients with the server as users connect. Most servers work with this option, and it adds client registrations over time.